**Are there separate add, edit and delete methods for claude.ai project tags in the Python SDK?**

One method covers all three. In the Admin API beta for eligible Claude Enterprise organizations, `projects.tags.update` takes the project ID and a `tags` map:

```python
import anthropic

client = anthropic.Anthropic()

client.beta.organization.apps.projects.tags.update(
    "claude_proj_01KGp4eZNug9ri4kE35RSppq",
    tags={"cost_code": "CC-4410", "team": "research"},
)
```

Each entry pairs a tag key, the category you report on, with a value. Use the tag key's name, like `cost_code`, and not its `tkey_` ID. A string sets or changes the tag, and `None` removes it. Any tag you leave out of the map keeps its current value. The SDK sends the `ce-project-tags-2026-10-09` beta header for you.